Your authorization endpoint is where Claude sends the browser after a person adding your connector clicks **Continue with Claude**, part of signing in with Claude (beta). The URL looks like this:

```text
https://auth.example.com/authorize?response_type=code&client_id=CLAUDE_CLIENT_ID&...&idp_hint=claude
```

The `idp_hint=claude` parameter reflects the person's choice. `CLAUDE_CLIENT_ID` is the client ID that your server uses for Claude. Don't mistake it for the client ID of the OAuth app that you set up in the Claude Console.